**Claude workloads where per-token price decides the cost search**

Some Claude workloads use mostly input tokens, finish in a single shot, and barely react to a change in effort. Per-token price dominates for them, so an eval-driven search across model tiers and effort levels should reserve its repeats for the lowest tiers and anticipate a fast descent toward them. The starting cell does not move: it remains the highest cost-plausible new-generation tier at low effort. Workloads with this profile are called the exception class.